Zero data retention (ZDR) for Claude Code lets a Claude Enterprise organization's Business Associate Agreement (BAA) cover Claude Code (local mode) through ZDR. That coverage doesn't extend to Cowork, unified Claude, cloud sessions, cloud scheduled tasks, or Remote Control. The unified HIPAA configuration is meant to replace ZDR for Claude Code, but applying it doesn't remove ZDR. Contact your Anthropic account team before changing anything, and they'll help with the switch. If you want to keep your existing access through ZDR, don't apply the configuration.